An advertiser who wants to run Facebook Ads and Instagram ads from Claude can do so by connecting a Meta ad account through a plugin. The Claude marketplace lists one for this purpose under the full name Meta Ads by OG: Facebook & Instagram Ads. Both advertising platforms in the name, Facebook and Instagram, are reached through that connected Meta ad account.